The Claude Customer Support Agent README walks through creating an Amazon Bedrock knowledge base. In the AWS Console, the developer selects Amazon Bedrock, clicks "Knowledge base" under "More", and clicks "Create knowledge base". Next comes a name, and "Create a new service role" can be left as is. The developer chooses a source (Amazon S3 in the example) and a location, selects an embedding model (Titan Text Embeddings 2 in the example), picks "Quick create a new vector store", and confirms. The knowledge base ID is then available from the knowledge base overview.